A product dashboard can be read from the headline down to the detail when it has five tiers. It opens with the North Star metric, shown with a trend line and target. An L1 scorecard of health indicators comes next, followed by key funnels or conversion metrics, then recent experiments and launches. Investigation material, meaning L2 diagnostic metrics, segment breakdowns and detailed time series, goes last or behind a drill-down. This ordering is the dashboard layout recommended by the metrics-review skill in the product-management plugin that Anthropic publishes in the anthropics/knowledge-work-plugins repository on GitHub.